`NWS_API_BASE` and `USER_AGENT` are the two constants in the Rust weather server from the Model Context Protocol (MCP) tutorial. The first points to the National Weather Service API, which supplies the weather data. Responses are deserialized into structs marked `#[derive(Debug, Deserialize)]`, and `#[serde(rename = ...)]` maps a camelCase JSON field to a snake_case Rust field.

```rust
const NWS_API_BASE: &str = "https://api.weather.gov";
const USER_AGENT: &str = "weather-app/1.0";

#[derive(Debug, Deserialize)]
struct AlertProperties {
    event: Option<String>,
    #[serde(rename = "areaDesc")]
    area_desc: Option<String>,
    severity: Option<String>,
    description: Option<String>,
    instruction: Option<String>,
}
```